"Where do I say which preview feature I want?" asks the developer of an interactive bedtime story app. They have switched the Rust code over to the beta side of the client and are now searching the client setup for a place to name the feature.

With the Anthropic Rust SDK (beta), the name belongs on the request. The params builder has an `add_beta()` method that takes an `AnthropicBeta` value, chained alongside the model, token limit and messages:

```rust
let question = BetaMessageParam::user("Hello, Claude");
let params = MessageCreateParams::builder()
    .model(Model::ClaudeOpus5_6)
    .max_tokens(1024)
    .messages([question])
    .add_beta(AnthropicBeta::ContextManagement2025_06_27)
    .build();
```

This example names the `ContextManagement2025_06_27` beta for a request to `Model::ClaudeOpus5_6`. The params use types from `anthropic::types::beta`, and the story app sends them with `client.beta().messages().create(params).await?`.